**Streaming a message response in Rust**

A Rust program that wants a reply as a sequence of events, rather than as one finished object, needs an `EventStream<MessageStreamEvent>`. The Anthropic Rust SDK provides it through `client.messages().create_stream`. When the whole `Message` in a single value is enough, the method to call is `client.messages().create`. Switching between them requires no different params type and no different endpoint: each takes `MessageCreateParams` and each calls `POST /v1/messages`.

```rust
// params: MessageCreateParams
client.messages().create_stream(params).await // EventStream<MessageStreamEvent>
```